With `tool_choice` set to force a call, a Claude Messages API response begins with that tool call and contains no thinking. This holds even when adaptive thinking is active, the mode in which Claude otherwise determines per request whether to reason. Forced tool use also isn't universal: some models reject it, so a developer should confirm that the chosen model accepts it before relying on it.